Freight invoices at a shipping broker flow through a Java parser and then a Go notifier. Both services will ask Claude, on the company's Google Cloud project, to explain odd line items, and the developer assumes one dependency each will do.

Each language needs two for Claude Models on Google Cloud (Google managed). Java connects through `VertexBackend` and adds these in Gradle:

```kotlin
implementation("com.anthropic:anthropic-java:3.27.0")
implementation("com.anthropic:anthropic-java-vertex:3.27.0")
```

A Maven build declares the same pair: group `com.anthropic`, artifacts `anthropic-java` and `anthropic-java-vertex`, version `3.27.0`.

Go connects through `vertex.WithGoogleAuth()` and fetches the SDK along with its `vertex` package:

```bash
go get github.com/anthropics/anthropic-sdk-go/v2
go get github.com/anthropics/anthropic-sdk-go/v2/vertex
```

In both services the SDK client uses Application Default Credentials, so local setup might call for `gcloud auth application-default login`.